**Persistent context for Claude**

Persistent context means information about a person's work that stays available to an AI between sessions. It matters because AIs such as Claude tend to answer generically when they lack context about that work. Over time, a user builds a system in which the AI can access what it needs, so conversations don't start from scratch. Standing instructions, added in Claude's Settings, are one way to do this.